**Where a Claude Code mod states its name, version and author**

To record what a Claude Code mod is called, which version it is, what it does and who wrote it, write a JSON object like this one, taken from a sample mod that opens a pane:

```json
{"name": "gallery", "version": "0.1.0", "description": "Opens a pane that draws one sample", "author": {"name": "Your Name"}}
```

This file is the mod's manifest. Its place is `.claude-plugin/plugin.json` under the mod's directory, separate from the `hooks` directory that holds the code.